Sofia unboxed a new laptop, installed Claude Code, and made bringing over her configuration the very first thing she tried. She was told the command is "not yet available in this build", although she had only just installed it.

The command, `claude import`, depends on a feature flag that Claude Code fetches from Anthropic and caches on disk. On a fresh installation where no session has been started, the flag hasn't been fetched yet, so the first `claude import` can print this message even when the feature is available to her.

The fix is short. Sofia starts `claude`, waits for the session to load, exits, and runs `claude import` again. This applies to fresh installations; where feature-flag fetching is off, such as through Amazon Bedrock or with `DO_NOT_TRACK` set, the command stays unavailable.